A debate-practice app lets Claude look up evidence on the web while students prepare their arguments. Its developer set every reusable part of the prompt to be kept for an hour, yet responses show tokens written for five minutes. She searches her code for a forgotten setting and finds none.

Her code is probably fine. In Claude prompt caching, the `usage` object has a `cache_creation` breakdown: `ephemeral_5m_input_tokens` counts tokens written with the 5-minute lifetime, and `ephemeral_1h_input_tokens` counts those written with the 1-hour lifetime. Web search is a server tool, and server tool results are cached automatically. That explains `ephemeral_5m_input_tokens` writes that nobody requested when server tools such as web search are in use.

These writes are part of `cache_creation_input_tokens`, which equals the sum of the values in `cache_creation`, so they appear in that total as well.